**`rate_limits` in Claude Code statusline scripts**

`rate_limits` is a field that Claude Code 2.1.80 (March 19, 2026) added to statusline scripts, the scripts that produce the content of the status line. The field was added for displaying Claude.ai rate limit usage. It covered two windows, a 5-hour window and a 7-day window, and carried the values `used_percentage` and `resets_at`.